For the landing page of a résumé-building app, a front-end developer doubled the "Sign up with Claude" button's text from 14 to 28 pixels. The logo, padding and rounded corners doubled with it, but the edge line looks exactly as thin as before. Should it be thickened to keep the proportions?

No, this is the intended design. On the Claude button for Claude Platform OAuth, every size scales with the button's font size except two: the border, which stays at 1 pixel, and the focus outline. The CSS shows why. Scalable sizes use `em` units, and the fixed ones use pixels:

```css
border-radius: calc(8em / 14);
border: 1px solid var(--claude-button-border);
outline: 2px solid var(--claude-button-text);
```

At 28-pixel text the corner radius is 16 pixels and the border remains 1. Claude Platform OAuth is in beta; it can change and might not be suitable for production use.